**Tracing where a Claude Tag workspace setting comes from**

To learn which settings level produced a value on a Claude Tag Slack workspace, check the field that accompanies `settings` in the beta Claude API response. Because several levels can add text to `instructions`, that member is a list running from the broadest level onward, matching the order in which the text is joined, and it is empty if none adds text. For `model`, `enabled`, `reply_mode`, `guest_policy` and `environment_id`, there is one level or null. The field holding this information is `sources`.